**How many tries is enough?**

A zoo's developer is configuring the job that publishes a feeding-schedule plugin and looks for an official retry count to copy into the settings.

Claude Platform's Plugins API leaves that number to you. When an upload fails and the check for a stored copy leads to a resend, two rules apply: wait with backoff between uploads, and stop at a limit that you set. At the limit, the job quits uploading and someone contacts support with the `request_id`, so the job should log that value.

A cap matters because repeated uploads can each store a version, and a single version cannot be deleted. The SDK also retries by default, sending an upload up to three times per call. Setting `max_retries` (`maxRetries` in TypeScript and PHP) to `0` on the uploading client makes each call one request.